**Keep disabled and `disableDirectMcpSkills`: holding MCP skills off**

**Keep disabled** is an option for **Skills over MCP** in **Organization settings > Connectors**. An Owner selects it so that connector skills stay off when Claude Code's MCP (Model Context Protocol) skills turn on by default for Team and Enterprise `/login` members on January 21, 2027. It covers connectors only. For other servers, including plugin servers, set `disableDirectMcpSkills` to `true` in a managed settings source already in use. Both changes must be made before that date. If the Owner sees no **Keep disabled** button, connector skills don't change on January 21.